Picture a picker with two dropdowns, one for choosing a skill on Claude Platform and one for choosing a version of that skill. The first dropdown needs a list of skills, which comes from `GET /v1/skills`. The second needs the versions of the selected skill only, so its request puts the skill ID in the path: `GET /v1/skills/{id}/versions`. The Skills API calls these two operations List Skills and List Versions respectively.